**My Claude Code scheduled task opens a fresh project thread on every run. Can I have pull requests start it too?**

Not with a GitHub trigger. When each run of a Claude Code cloud scheduled task (formerly a routine, in research preview) opens a new project thread, GitHub events can't start that task.

Two other trigger types are the ones to use in that case. A schedule trigger runs the task on a recurring cadence such as hourly, daily or weekly, or a single time at a chosen future moment. An API trigger gives the task a dedicated HTTP endpoint that starts a run when you POST to it with the task's bearer token. API triggers are added on the web at claude.ai/code/routines, not from the CLI.